**Q: If I turn on a connector as a Claude Cowork admin, every user's account is hooked up right away, isn't it?**

Not by that step alone. Claude Cowork uses a two-gate model for connectors (MCPs), which link the agent to other systems. An admin enables each connector org-wide, and each user then individually authorizes their own account. A per-role connector control also exists: enabling a connector makes it available to everyone in that role, and groups from the organization's identity provider (IdP) can be assigned to roles. In "Zero risk isn't the job: a CISO's guide to agentic AI," Anthropic Deputy CISO Jason Clinton points out that the admin's decision about which connectors to turn on is also the decision about which data the agent can reach.